**How to find and read a saved demand intake**

The `/demand-intake` skill in the litigation-legal plugin of Anthropic's claude-for-legal repository stores each demand's pre-drafting answers in a file named intake.md.

**Step 1: work out the slug.** A slug is the short name given to the demand, built as `[type]-[counterparty-short]-[yyyy-mm]`. The skill confirms that no other demand in the folder uses it.

**Step 2: open the file.**

```
~/.claude/plugins/config/claude-for-legal/litigation-legal/demand-letters/[slug]/intake.md
```

**Step 3: check the header.** A work-product header comes first, followed by fields that include these:

```markdown
**Status:** intake | ready-to-draft | drafted | sent | closed
**Strategic block:** answered | partial | skipped
**Skipped reason:** [if applicable]
```

The strategic block is the extra set of questions asked for material demands or under `--full`. A user who declined it is recorded with `strategic_block: skipped`, and `skipped_reason` contains whatever reason the user gave, or null if there was none.

**Step 4: read the sections in order.** Posture leads, and the draft skill reads from it. Parties, Triggering event, Legal/contractual basis, Desired outcome, Deadlines, Prior outreach and Distribution follow. Next is Strategic, where applicable, and then a Seed documents table listing documents and their paths.

**Step 5: compare the two materiality calls.** The file ends with a pair of judgments, one from the automatic heuristic and one from the user:

```markdown
**Auto-heuristic says:** [material / immaterial — with reasoning]
**User call:** [material / immaterial / TBD at post-send]
```